**`This request exceeds your group's budget`**

`This request exceeds your group's budget` is a Claude apps gateway message shown in Claude Code when your group's pooled budget is used up. The message names the steps to follow:

```text
This request exceeds your group's budget. Ask your organization's admins to raise it, or try again after it resets on November 1 at 00:00 UTC.
```

Either ask the organization's admins to raise the budget, or wait for the reset it names.